**I switched a connector off in one Claude chat yesterday, and today it's off in a brand-new chat too. I thought that toggle only affected the one conversation?**

It can reach further than that. Turning off a connector's toggle, found under **+** in the message box, stops Claude from using that connector in the conversation you're in. Outside a project, it also turns the connector off in your new chats until you turn it back on, which explains what you saw today.

To restore it, select **+** in the message box, find the connector under **Connectors** or **Plugins**, and turn the toggle on. The connector stayed connected to the outside service the whole time, so the toggle is all you need to change.